**Copying an ID from the address bar**

For one kind of claude.ai project, the URL is enough to get the ID for a Claude Enterprise project tag request. Open the project, take the text after `/project/`, and stop at a question mark if there is one. Any person able to open the project can do this. It works for the new projects experience, in which Claude coordinates related work in one ongoing conversation. The copied ID starts with `chan_`, and the beta Admin API takes it wherever a `claude_proj_` ID would be sent.